**Why `/context` shows approximate counts**

Approximate numbers in Claude Code's `/context` output, with no error shown, can mean that the LLM gateway offers no token-counting route and Claude Code is estimating from characters. The Claude apps gateway, which Anthropic provides for self-hosting, is a special case, since there Claude Code may get the count by sending a billed request. No beta header needs forwarding for this feature. Exact counts come from having the gateway expose the `count_tokens` endpoint.